**Design note: how the Anthropic Ruby SDK sends requests, as of 0.1.0-alpha.1**

This note collects the transport-level changes that version 0.1.0-alpha.1 of the Anthropic Ruby SDK (anthropic-sdk-ruby) introduced on 2025-04-08. They concern timing, concurrency, request bodies and parameter naming.

**Timing.** Timeouts became configurable on the client. The client also started sending a request header named `X-Stainless-Read-Timeout`. Anyone inspecting outgoing traffic from that release would have seen this header coming from the SDK client itself.

**Concurrency.** Two changes addressed concurrent programs. Enum classes were made thread safe. Separately, overlapping HTTP requests within the same Fiber became supported; a Fiber is Ruby's lightweight unit of cooperative concurrency.

**Request bodies.** JSONL, a format that holds one JSON value per line, gained support, including JSONL uploads. Streaming uploads were added too. The encoder was broadened so that every valid JSON type could be encoded.

**Parameter and field names.** An API request can carry values in the path, the query string, the headers and the body. The release began escaping path params. It also supported the case in which a query param, a header param and a body param share an identical name. On the Ruby side, fields whose names collide with Ruby internals were renamed, which means a Ruby field name can differ from the name used by the API when such a clash exists.

None of these items appeared among the release's breaking changes. One related body-encoding change did: objects in multipart encoding began to be encoded as JSON.